An LLM gateway for Claude Code comes with a tradeoff: it becomes infrastructure that the organization operates. Claude Code adds capabilities with each release, and the gateway, which sits between Claude Code and the model provider, has to forward them. A gateway that doesn't forward a capability breaks the corresponding feature. The gateway product therefore needs to be kept updated as Claude Code evolves, and Anthropic doesn't maintain third-party gateway products.